Prospecting is the feature of the Common Room plugin for Claude that builds prospect lists. Its Claude marketplace listing gives four criteria for building a list: industry, size, location, or signal activity. The feature serves two aims, which are finding net-new companies and surfacing warm contacts in accounts that the user already has.